**Q: My Wix store isn't converting. How do I tell whether shoppers are really dropping out or my tracking is just broken?**

Try the `wix-stores-conversion-funnel-diagnostics` skill, part of the WiX Stores Sales & CRO - Automations.app plugin in the Claude marketplace. Its listing says the skill diagnoses why a Wix Stores store is not converting, working from two inputs: the store's URL and aggregate funnel data. From these it finds the step that is losing sales, distinguishes tracking issues, and recommends a measured fix. The part about distinguishing tracking issues is what bears on your question, since it separates problems with tracking from a step that loses sales.